**`prompt_id`**

`prompt_id` is a UUID in the JSON that Claude Code passes on stdin to a status line script, the shell command that renders the bar at the bottom of the interface. It identifies the user prompt currently being processed and matches the `prompt.id` attribute on OpenTelemetry events. The field is absent until the first user input.

```json
{
  "prompt_id": "550e8400-e29b-41d4-a716-446655440000"
}
```